**How to gather Anthropic's security and compliance documents for a review of Claude**

1. **Start at the Trust Portal.** Anthropic's security documentation is available there, including SOC 2 Type II reports and the ISO 27001 and ISO 42001 certificates.

2. **Ask for accessibility reports.** Accessibility Conformance Reports (VPATs) covering the Claude web and mobile apps are available on request.

3. **Review the hosting environment for FedRAMP questions.** Anthropic explains that FedRAMP and DoD Impact Levels certify cloud services (IaaS, PaaS, SaaS), while an AI model is a software component. Claude models are deployed inside authorized environments, and the customer keeps its compliance posture through the hosting platform.

4. **Look under Palantir on the FedRAMP Marketplace.** The FedRAMP High authorization for Claude for Government is listed under Palantir Federal Cloud Service – Supporting Services, since the product runs on Palantir's FedStart platform. Requests for the documentation package go directly to FedRAMP through the FedRAMP Package Access Request Form.

5. **Confirm which controls the plan includes.** Claude Enterprise has SSO, domain capture, SCIM provisioning, role-based permissions, audit logs, custom data retention, the Compliance API and a US-only inference option. The Team plan has SSO and domain capture but lacks SCIM and audit logs.

6. **Check HIPAA eligibility where health or personal data is handled.** Anthropic offers Enterprise and API customers a HIPAA-ready configuration, with the ability to sign a Business Associate Agreement (BAA). It presents this option for agencies such as state and local governments that handle PHI (protected health information) or PII (personally identifiable information).